**Q: Suppose I keep the engineered T cell and drop GLP-1. Where does the case study in Anthropic's Bio-Research plugin point me?**

It points to local-acting peptides. In the Parameter Fixation Strategy of the plugin's scientific-problem-selection skill, one reframing of the proposed GLP-1 (glucagon-like peptide-1) project fixes the engineered T cell and lets the application float. The better options it lists are cytokines, chemokines and growth factors, aimed at oncology, autoimmunity or regeneration. GLP-1 is judged suboptimal in this framing because it doesn't leverage the T cell's natural capabilities. The skill says this version of the project best suits a trainee in an immunology or cell engineering lab.